"Why does it take so long before Claude Code starts working on our monorepo?" Developer-experience engineer Sam has been timing session startup with a stopwatch and cannot tell which part is slow.

The runner in a Claude Code self-hosted environment (public beta on Team and Enterprise plans), the process that executes cloud sessions on Sam's hosts, exposes three Prometheus histograms for startup:

- `claude_code_self_hosted_runner_session_init_duration_seconds` covers session init as a whole.
- `claude_code_self_hosted_runner_session_init_step_duration_seconds{step}` breaks init into `connect`, `prepare`, `sources`, `branches`, and `launch`.
- `claude_code_self_hosted_runner_checkout_hook_duration_seconds{result}` times the `checkout` hook, by a result of `ok`, `failed`, or `timeout`.

The per-step and `checkout` hook histograms require Claude Code v2.1.345 or later. Sam confirms the slowdown in the overall histogram, compares steps to find the longest, and reads the hook histogram for slow, failed or timed-out runs of the team's `checkout` hook.